**`BetaTool`**

`BetaTool` defines a custom tool in the Claude beta Messages API. It requires a `name` of 1 to 128 characters matching `^[a-zA-Z0-9_-]{1,128}$`, which is how the model calls the tool and how it appears in `tool_use` blocks. It also requires `input_schema`, a JSON schema of `type: "object"` with optional `properties` and `required`, defining the shape of the tool's input. The tool's own `type` is optional and may be `"custom"` or null.

```json
{
  "type": "custom",
  "name": "lookup_order",
  "input_schema": {
    "type": "object",
    "properties": {"order_id": {"type": "string"}},
    "required": ["order_id"]
  }
}
```